Setting up the Files API on a self-hosted Claude Managed Agents server turns on uploads, which are impossible before setup. Three limits remain afterward. Clients can't download files that were uploaded. Workers that you start yourself don't get files. On Kubernetes, sandboxes receive files only after you take the additional step of turning on copying.